**The skills blog post and the frontend-design skill**

"Improving frontend design through skills" is an Anthropic blog post that gives a detailed guide to better frontend design, at https://www.claude.com/blog/improving-frontend-design-through-skills. A companion resource, the full definition of the frontend design skill, lives in the `anthropics/claude-code` GitHub repository at this path:

```text
plugins/frontend-design/skills/frontend-design/SKILL.md
```

Both go further than `<frontend_aesthetics>`, the short sample system prompt that Anthropic offers for more distinctive front ends.